`RequestID` is the field of `*anthropic.Error` that gives the request ID of a failed Claude API call in the Go SDK. It is read from the variable that `errors.As` fills in, the same one that supplies `StatusCode`. Both fields suit the `default` branch of a status switch, where errors without their own case land.

```go
var apierr *anthropic.Error
if errors.As(err, &apierr) {
    log.Println(apierr.StatusCode, apierr.RequestID)
}
```